**project.json: top-level fields**

`project.json` is the configuration file that the `forecast_scope.md` prompt in Anthropic's Clinical Trial Forecast skill asks Claude to write for one trial forecast. Its top-level fields are:

```
title
scope_label
public_thesis
focal_trial
indication
target
asset
report
simulation
registry
notes
```

The prompt closes by requiring that the result be returned as JSON matching the project schema exactly.